An admin who makes a tag mandatory might expect every row of spend to carry a value, but the Usage and Cost Analytics API on Claude Platform still returns rows without one in its beta reports (header `analytics-usage-cost-2026-08-24`). Chats and sessions that lacked a value count there, including all incognito chats. So does usage inside a project that lacked a value for the tag, regardless of whether the chat or session was tagged before being moved in. These are two of the kinds of usage found where `tags.claude_apps` is `null`.